Checking that `stop_reason` equals `tool_use` before executing a tool is sound practice on Claude Opus 5.5, just as it is on models later than Claude 5.5. For Claude 5.5 and earlier models and Claude Mythos Preview, this is the single piece that carries over from the Claude API's troubleshooting help for calls to `strict: true` tools that are absent or truncated. Everything else under the heading "A strict tool call is missing or cut off" in Troubleshooting structured outputs concerns later models alone.